**Why "let me rephrase that" shouldn't be a follow-up turn**

Sending a reworded message as the next turn seems natural after Claude declines a request, but on a message thread (Claude API beta, server-held conversation) it would leave the declined turn in place if the API already holds it. Put the new wording, or no such turn at all, in a create request that starts a fresh thread. An exception is a response with a `compaction` block, where only the summary was refused and nothing was stored. The value that calls for this handling is `stop_reason: "refusal"`.